**Attaching to an existing Managed Agents session: steps, in order?**

*Async Python. Session may already be over.*

Anthropic's reference custom tool loop for Claude Managed Agents (beta; Python 3.11+, `anthropic` 2.19.0+) takes four steps. It opens the event stream, quits if the session's status is `"terminated"`, replays the history, and then reads live events. Trimmed to those calls, inside its reconnect loop:

```python
sessions = AsyncAnthropic(max_retries=10).beta.sessions

while True:
    async with await sessions.events.stream(session.id) as stream:
        if (await sessions.retrieve(session.id)).status == "terminated":
            break
        async for event in sessions.events.list(session.id):
            track(event)
        async for event in stream:
            track(event)
```

`track` is the function that updates call state and skips duplicates by event ID. The stream opens before the history is listed so that no event falls between the two. Note the `async with await` pairing on the stream call.